**Putting the right unit and time span on two numbers**

Henrik builds reporting tools for several client organizations. His template prints a dollar sign before every spending figure and heads the column "this month", and he wants those labels to come from the data.

Two fields in a `BetaSpendSummary` supply them. That object is the per-member effective-limit row in `spend_summary`, returned by Deny Spend Limit Increase Request in the Claude API's beta organization API. `currency` holds the ISO 4217 code of the organization's billing currency, such as `"USD"`, and it is the unit for both `amount` and `period_to_date_spend`. Those two values are expressed in the currency's minor unit, cents for USD. `period` names the span that the row's effective limit and spend cover: `"daily"`, `"monthly"` or `"weekly"`.

Henrik can take the symbol from `currency` and the column heading from `period`.